**Shipping the runner source with the webhook function**

The webhook function in the Vercel self-hosted sandbox quickstart (anthropics/claude-quickstarts) uploads `runner/runner.mjs` into every Vercel Sandbox it creates, so the runner's source has to be deployed together with the function. The `includeFiles` setting arranges that. A second setting, `maxDuration: 60`, fixes the function's maximum duration. Both are declared in the quickstart's `vercel.json` file and apply to the function in `api/webhook.ts`.